**Do I really need to open the transcripts?**

*I'm iterating on a Claude-powered app against a fixed eval, and every run gives me a nice set of aggregate numbers. Honestly, I'd love to just skim those, guess the pattern and pick my next fix. Is that enough?*

No, read the actual transcripts. In eval hill-climbing (running the eval, changing the code and rerunning until the score levels off), pattern-matching on summary statistics is one of the habits that makes the loop fail. The step after each run is reading the failures, and the transcripts are where you see what happened in those cases. The `/claude-api hillclimb` workflow is opinionated on this point: it treats transcript reading as part of the discipline that decides whether the loop works.